An empty project ID in a transcript response says nothing about whether the cloud session belongs to a project. The Compliance API (Claude Enterprise only) nulls that field on every call to `/v1/compliance/apps/sessions/remote/{session_id}/messages`, along with the user's email address and the starting user. Look the session up through the remote session list endpoint to fill them in. The scheduled task ID needs no second lookup, since `scheduled_task_id` matches on both endpoints. The three blanked fields in the `session` envelope are `claude_project_id`, `user.email_address`, and `started_by_user`.